The `tool_result_content` function in the Python "Build an MCP client" tutorial (MCP Python SDK 2.4.0 or higher) includes a filter that removes empty text. After each block of a Model Context Protocol tool result has been converted to an Anthropic content block, the function discards any block whose `text` is an empty string. The step exists because Anthropic's Messages API rejects empty text blocks.

```python
content = [block for block in content if block.get("text") != ""]
```

Image blocks have no `text` key, so they pass through this line unchanged.